**Handling every page of a PDF in Python**

To pull text from all pages of a PDF, or to save each one as an image, the pdf skill reference of Anthropic's claude-agent-sdk-demos research agent wraps the document in Python's `enumerate`, which supplies an index alongside each page. The text version reports how many characters each page holds:

```python
import pypdfium2 as pdfium

pdf = pdfium.PdfDocument("document.pdf")
for i, page in enumerate(pdf):
    text = page.get_text()
    print(f"Page {i+1} text length: {len(text)} chars")
```

For images, the loop body instead calls `page.render(scale=1.5)` and writes JPEG files at `quality=90`. Both loops run on pypdfium2.